**Q: My codebase already builds annotations with `mcp.types.ToolAnnotations`. Must I rewrite them all to use the class from `claude_agent_sdk`?**

You don't have to. The Claude Agent SDK for Python accepts annotations of either type: the `mcp.types.ToolAnnotations` class from the MCP (Model Context Protocol) SDK, or its own `ToolAnnotations`. Annotations are behavioral hints about a tool, passed as the `annotations` argument of the `tool()` decorator.

The Agent SDK's class extends the MCP one and adds a `maxResultSizeChars` field. That field sets how many characters of a tool's text result, up to 500,000, Claude Code keeps inline in the conversation instead of saving to a file. Results containing images aren't affected. The typed field requires Python Agent SDK 0.2.140 or later. To use the Agent SDK's class, import it with `from claude_agent_sdk import ToolAnnotations`.